**claude /logout and auth.json**

`claude /logout` is the first step in the clean logout and login that Anthropic's `claude-code-monitoring-guide` troubleshooting guide prescribes for repeated authentication prompts or login failures in Claude Code. After running it, the user closes the terminal, opens a new one and runs `claude`. Should the issue persist, the guide says to clear auth data by deleting `auth.json` and starting Claude Code again:

```bash
rm -rf ~/.config/claude-code/auth.json
claude
```